**`.describe()` and `.default()` in an MCP tool's Zod input schema**

`.describe()` and `.default()` each have a specific effect in the Zod input schema of a tool built with v2 of the MCP TypeScript SDK. Text passed to `.describe()` becomes the argument's JSON Schema `description`, which is the only documentation the model gets for that argument. A field with `.default()` is optional for the caller and always present in the handler's arguments. The mcp-builder skill's v2 guide uses both on its `limit` and `offset` fields:

```typescript
limit: z.number().int().min(1).max(100).default(20).describe("Maximum number of users to return"),
offset: z.number().int().min(0).default(0).describe("Number of matches to skip, for pagination"),
```